When an adverse event is serious, unexpected and related all at once, it moves onto an expedited track. The sponsor sends it to FDA within the regulatory timeframes, and notice goes to investigators at every site in the study. The clinical-trial-protocol skill in Anthropic's anthropics/healthcare repository, which drafts preliminary protocols for drug and device trials, names such an event a Suspected Unexpected Serious Adverse Reaction (SUSAR).